**Arrow label placement in tres-tx-story: what are the rules?**

In the TRES Finance plugin's tres-tx-story skill, every amount label on a transaction arrow goes at that arrow's midpoint x and 12px above it. The midpoint is 191 for outflows (wallet to contract) and 457 for inflows (contract to wallet). The skill lists the rules under "no exceptions":

```
Label x = midpoint_x of arrow (191 for outflows, 457 for inflows)
Label y = arrow_y - 12
text-anchor = "middle"
font-size = 10.5px
font-weight = 500
```

It also gives Claude two prohibitions. Two labels must never share the same y coordinate, and `text-anchor="start"` must never be used for labels that fall near node edges.